"We pay Amazon, so Amazon's terms cover the prompts." A developer of a crossword-hint app says this in a planning meeting after seeing the Claude charge arrive through AWS Marketplace. The app uses Claude Platform on AWS, and for that offering the statement is wrong.

Responsibility is split by the kind of data. Anthropic is the data processor for inference inputs and outputs, meaning the clues sent to the model and the hints that come back. AWS processes billing and identity metadata under the marketplace model. Customers who use Claude through Claude Platform on AWS are subject to Anthropic's data use terms, published at https://www.anthropic.com/legal, so that is where the team should read how its prompts and outputs are treated.

The developer may be thinking of Claude in Amazon Bedrock, a different offering in which AWS is the inference data processor.